A contractor finishing a job for a yoga-studio scheduling app wipes working directories and shell history on the last day. One directory holds the Terraform that builds the studio's Google Cloud bucket for Claude's safety data.

That directory should be handed over whole, along with the apply command. For customer-owned storage in Enterprise Frontier Safeguards (beta), `customer-bucket-setup-gcs.tf` is applied like this:

```bash
terraform init
terraform apply \
  -var "project_id=acme-claude-storage" \
  -var "project_number=123456789012" \
  -var "organization_id=8a3f2c1e-5b7d-4e9a-a1c6-2f4e8d0b7c35" \
  -var "bucket_name=acme-claude-retention" \
  -var "region=us-east5"
```

The values above are examples. The Claude Console dialog displays both commands with your own values filled in, but only for a while. Once the setup test passes (Claude Console path) or the bucket is activated (Admin API path), the Console doesn't show the command again.